Anthropic's sandbox runtime was introduced on October 8, 2025 as an open source research preview. It lets developers define exactly which directories and network hosts an agent can access, without the overhead of spinning up and managing a container. The runtime can be used to sandbox arbitrary processes, agents and MCP servers. Anthropic announced it in the article "Beyond permission prompts: making Claude Code more secure and autonomous".